Dana runs a three-person landscaping company and uses Claude to decide which prospects to phone each morning. Before relying on that list, she wants to know which mistakes the tool has been written to avoid.

The tool is the lead-triage skill, part of Anthropic's Small Business plugin in the `anthropics/knowledge-work-plugins` GitHub repository. Its gotchas reference file, `small-business/skills/lead-triage/reference/gotchas.md`, names four pitfalls, each with a reason it matters, a bad example and a good one:

1. A bare "pipeline" request is ambiguous and should not set off full scoring.
2. Stale engagement data can inflate a lead's score.
3. Existing customers can show up in the lead list.
4. Proposed calendar slots can conflict with events already booked.

Dana can read that file to see the behavior the skill asks of Claude in each case.